**Our agent wrote an API key into its memory store. How do I scrub it from the history?**

Delete the memory and redact the affected versions. Claude Managed Agents memory stores (public beta) save an immutable `memver_...` version for every change, and redaction is the tool for clearing content out of one. It is meant for leaked secrets, PII and user-deletion requests. In the Python SDK:

```python
client.beta.memory_stores.memory_versions.redact(version_id, memory_store_id=store.id)
```

The raw HTTP equivalent, under the `agent-memory-2026-07-22` beta header, is:

```
POST /v1/memory_stores/{memory_store_id}/memory_versions/{version_id}/redact
```

Each call targets one version ID, so repeat it for every version that contains the key. Credentials belong in vault `environment_variable` credentials, never in a memory store.